**Choosing and readying a machine for sessions with memory**

A machine that will serve self-hosted Claude Managed Agents sessions with memory stores attached has one hard requirement and one recommendation. It has to be a POSIX system, meaning Linux or macOS. Its filesystem should preferably be case-sensitive. Once the machine is chosen, one setup task remains before the SDK worker (`EnvironmentWorker`) is launched, which is to create and take ownership of the directory where stores are mounted, `/mnt/memory`:

```bash
sudo mkdir -p /mnt/memory && sudo chown "$USER" /mnt/memory
```